A finance operations lead at a design agency has been asked to remove a cap on Claude spending that was put in place for a project that ended last quarter. She would rather do it from a script than leave it on a to-do list. The Claude API has an endpoint for this, Delete Spend Limit, found among the beta organization endpoints of the API reference:

```
DELETE /v1/organizations/spend_limits/{spend_limit_id}
```

Each call removes one spend limit, the one whose ID appears in the path. What can be removed depends on the organization type. In a Claude Enterprise organization the call deletes a per-user override. In a Claude Console organization it deletes organization and workspace limits, though not the `usage_tier` limit, and deleting those limits through the API is in an early access preview.